**Q: Honestly, my Zoom Team Chat bot is small. Can I skip checking webhook signatures and add it later if it ever matters?**

A: You shouldn't. The Team Chat webhook guide in the Zoom plugin, a partner-built Claude plugin in anthropics/knowledge-work-plugins, marks this point as critical: "Always verify webhook signatures to prevent unauthorized requests." Its reasoning is that without verification anyone can send fake webhooks to your endpoint. The guide names three things such requests could potentially do: trigger unauthorized actions, cause denial-of-service attacks, or access sensitive data. It makes no exception for small bots. The check uses the `x-zm-signature` header that Zoom includes on every webhook, and the guide's basic handler runs it as the first step, before reading the event.